**One public DNS record is enough to block gateway sign-in**

An AWS internal dual-stack load balancer returns AAAA (IPv6) addresses in a public range, and that alone stops Claude Code from signing in to a Claude apps gateway behind it, because each address for the hostname must be private. Make the name resolve only to private addresses on developer machines, by removing the public record or using an internal-only name. Public space that the organization owns and uses internally can be declared in `gatewayInternalNetworks`. The refusal at `/login` begins `Gateway hosts must be on your organization's private network`.